Each new version of a plugin in the Claude directory can be followed through three stages: the scan, review, and publishing. The developer portal at claude.ai/directory/manage is where to watch it. When a plugin already shows **Published**, the card under its name also reports what is happening with any newer version, for example that it is being scanned, waiting with a reviewer, or not passing. Anthropic's "Submit your plugin" guide covers following a version through these stages.